"Do I have to remember a special command, or can I just ask?" The owner of a small online tea shop has installed the Marketing plugin from Anthropic's knowledge-work-plugins repository and wants a run of automated messages for new subscribers. Either route works, because the plugin's email-sequence skill has two triggers. The first is the slash command:

```
/email-sequence
```

Its argument hint is "[sequence type]", which tells him what to type after the command, such as onboarding or win-back. The second trigger is a plain request: the skill also applies when a user asks to create, design, build or draft an email sequence, drip campaign, nurture flow or onboarding series. Writing "draft a drip campaign for my new subscribers" therefore matches the trigger as well as the command does.